**Q: I've got results but no idea what they mean. I think the Bio-Research plugin's inversion workflow points that to the third strategy. Is that so?**

It does. Phase 2 of the workflow in the Problem Inversion Strategies reference matches kinds of obstacle to recommended strategies, and having data whose meaning is unclear maps to Strategy 3, answer seeking question, where you ask what question your data do answer. The other two pairings cover different trouble. A technical barrier in the middle of a project calls for Strategy 1, unfix parameters, which lets a fixed element of the project vary. Being unable to achieve the original goal calls for Strategy 2, pursuing a comparable goal.